**`GetPromptResultResponse` (MCP 2026-07-28)**

`GetPromptResultResponse` is the successful response that a server sends for a `prompts/get` request in Model Context Protocol (MCP) version 2026-07-28. It has `jsonrpc: "2.0"`, an `id` and a `result`. The `result` takes one of two forms: a `GetPromptResult`, which contains the prompt's messages, or an `InputRequiredResult`, by which the server indicates that additional input is needed before the request can be completed.

```ts
interface GetPromptResultResponse {
  jsonrpc: "2.0";
  id: RequestId;
  result: InputRequiredResult | GetPromptResult;
}
```